Issues #5 through #13 in Anthropic's archived Long-Horizon Coding Agent Demo were a cascade of failures caused by silently wiped environment variables, according to its ONBOARDING.md guide, which names `CLAUDE_CODE_USE_BEDROCK=1` as the setting repeatedly lost. The mechanism is an update command that overwrites the full set of variables on the AWS Bedrock AgentCore runtime, so anything missing from its Makefile target disappears without warning. The guide's rule is that every new variable goes into two targets: `launch` and the one that does the overwriting, `update-runtime-env`.

```bash
make update-runtime-env
```